Chat uploads in Claude have four limits. Each file can be up to 500MB, and one chat can hold up to 20 files. Images may measure up to 8000x8000 pixels, and PDFs are limited to 1000 pages. Beyond these figures, additional token limits may apply depending on how long the content extracted from the files is.